The request shape for per-message effort on the Claude API combines a system message with a beta header. Effort here means the level that trades cost against quality. The system message can't be placed arbitrarily, since there are rules for where it must go. There are also rules for when a change takes effect and how long it holds. The feature has its own errors and restrictions and a list of supported platforms and models, all given at `https://platform.claude.com/docs/en/build-with-claude/effort-per-message.md`.